An online furniture shop uses the Claude API in two ways: a live chat that answers shoppers' questions, and a nightly job that rewrites product descriptions. The dashboard shows a single average response time, and the developer is about to choose fixes based on it.

That blended number misleads. When an application has more than one kind of traffic, such as an interactive path and a nightly job, each should be profiled, ranked and reported separately. The developer splits the timing logs by path, finds the largest part of the wait in each, orders the candidate changes for each, and writes up two sets of results.

The lists can differ. Streaming, which shows a response as it arrives, suits the chat where a shopper is watching and is not relevant to the nightly job. An application with only one kind of traffic needs no such split.